The developer of a fiction-writing app on the Claude API built a dashboard that tags every Anthropic-originated audit event as "viewed by a person." One entry reports that a message was kept beyond normal retention, and she wonders whether the tag is right.

The tag may be wrong. Access Transparency, which records Anthropic personnel's access to covered content on the Compliance API Activity Feed, writes a `cmek_preserve` event when content is preserved. Preservation ordinarily follows human review, but the event is written whether a human reviewer or an automated safety pipeline initiated it. The record exists because the content's retention state changed, independent of who changed it.

Her dashboard should label `cmek_preserve` entries as "preserved" and keep the "viewed by a person" tag for `anthropic_access` events, which record human access only.